**Why is the claude-for-manufacturing plugin so strict about the downtime record's shape? A bit of mapping on the way in doesn't sound dangerous to me.**

The strictness comes from where the record lands. The `daily-production-report` skill already reads downtime events from the MES (manufacturing execution system) or historian export. When `breakdown-diagnosis` sends a record, it becomes a row in that same log and does not arrive as a separate feed. If the two shapes differed, the report would have to reconcile them. The downtime record contract warns that a reconciliation step between two sources of downtime "is precisely how a stoppage gets counted twice or dropped." Matching the shape exactly removes the need for that step, so diagnosed stoppages and exported stoppages sit together in one log.